**New to this. The Compliance API security posture results mention "manual" and "automatic" controls. What's the difference?**

The difference is who or what does the checking. A manual control can only be checked by a person. An automatic control gets a value by reading it from your organization, and that value usually comes from one of the organization's settings.

Being automatic doesn't guarantee a comparison: only some automatic controls are checked against a recommended value. You can see the distinction in the data that `GET /v1/compliance/organizations/{organization_id}/security_posture` returns. The `current_value` field is null on a manual control, and statuses such as `attested_completed` or `not_attested` describe manual controls, while `failed_check_accepted_risk` refers to an automatic check.